**Q: I'm new to Claude Code and ran `/clear` by mistake in the middle of a long debugging conversation. Is it gone for good?**

You should be able to get back to it. Claude Code 2.1.191 (June 24, 2026) added `/rewind` support for resuming a conversation from before `/clear` was run. Type this at the prompt:

```
/rewind
```

From there you can resume the conversation from a point before the clear, so you don't have to explain the bug again from scratch. This ability arrived in 2.1.191, so it depends on having that version or a newer one. Running `claude --version` in your terminal shows which version is installed.